**Signature checks on my Inference hooks server passed until I put a proxy in front. Now `headers["webhook-id"]` raises a KeyError. Did Anthropic stop sending it?**

More likely the proxy changed the capitalization. Inference hooks, available only to Claude Enterprise organizations, signs requests to your AI security server according to the Standard Webhooks specification, using three headers: `webhook-id`, `webhook-timestamp` and `webhook-signature`. Anthropic sends those names in lowercase, but proxies are free to re-case them, so the lookup must be case-insensitive. In Python, normalize the names first:

```python
lowercased = {name.lower(): value for name, value in headers.items()}
message_id = lowercased["webhook-id"]
timestamp = lowercased["webhook-timestamp"]
signatures = lowercased["webhook-signature"]
```

If a header is still missing after that, treat the request as unsigned.